A backend developer has a working AI agent on his laptop. His company now wants many such agents running in the cloud, and he does not want to write the hosting layer himself.

Anthropic offers Claude Managed Agents for this job. It is a suite of composable APIs for building and deploying cloud-hosted agents at scale, announced under the headline "Get to production 10x faster." Rakuten is one company that adopted it. According to Yusuke Kaji, General Manager of AI for Business at Rakuten, Managed Agents handles scalability and reliability, and it lets Rakuten scale safely without building agentic infrastructure itself. He also said it supports multiple environments, which Rakuten used to create separate workspaces for different use cases.